**Staying ready through a Postgres failover**

A Claude apps gateway can keep passing the readiness check while its PostgreSQL database fails over. The optional key for this is `readiness_grace_seconds`, which the example configuration shows with the value 300. It lives with the other database settings: `postgres_url` for the connection, and the optional `max_connections` and `connect_timeout_seconds`. All four go under `store` in `gateway.yaml`.

```yaml
store:
  postgres_url: ${GATEWAY_POSTGRES_URL}
  readiness_grace_seconds: 300
```